**Pmitz plugin for Claude: one piece runs locally and one connects to a hosted address, correct?**

Correct. The Pmitz plugin, which adds subscription plans, feature access and usage limits to an application, includes two such components. The first is Pmitz Local, and it runs on your computer. The second is Pmitz Sandbox, and it connects to the address `pmitz-mcp.web.app`. Both appear under "What's included" on the plugin's Claude Marketplace listing from Terpomo Software.